Having picked a content block delta event from a Claude API stream, C# code still needs the words inside it. The event's `Delta` property is the next step, and the string to print ends up in `text.Text`.

```csharp
await foreach (RawMessageStreamEvent streamEvent in client.Messages.CreateStreaming(parameters).CollectAsync(aggregator))
{
    if (streamEvent.TryPickContentBlockDelta(out var delta) &&
        delta.Delta.TryPickText(out var text))
    {
        Console.Write(text.Text);
    }
}
```

In this loop, `aggregator` is a `MessageContentAggregator`, `Console.Write` shows each piece on arrival, and the SDK method that picks the text from `delta.Delta` is `TryPickText`.